"Notifications walkthrough" is lesson 4 of 11 in "Model Context Protocol: Advanced Topics", a course on Claude Academy about the Model Context Protocol (MCP). Its listed length is 15 minutes. The lesson belongs to the "Core MCP features" part of the course, where it follows "Log and progress notifications" and precedes "Roots".